A monthly load of ten million input tokens and one million output tokens costs $75 at the base rates of Claude Opus 4.7, which are $5 and $25 per million tokens. At $4 and $20 per million, the same token counts come to $60. The Opus model with those lower rates also has a reliable knowledge cutoff nine months later, October 2026 instead of January 2026, and keeps the 1M-token context window and 128K-token max output. That model is Claude Opus 5.6.